A platform engineer wired up a hook that injects his team's code-review skill content into Claude Code sessions. A week later, the usage report shows almost nobody using that skill, and he suspects a reporting bug.

The numbers follow the rule that the Claude API's beta Get Skill Usage endpoint (`GET /v1/organizations/analytics/skills`, Claude Enterprise plan, API key with the `read:analytics` scope) applies. For both `distinct_user_count` and `invocation_count`, a skill counts as used only when it is explicitly activated: the model invokes it, or the user does through the skill's slash command, and its instructions are read into context as part of that activation.

Content that is hook-injected, preloaded or read as a plain file reaches the context without an activation and is not counted. Neither is a skill that is merely installed or listed as available. His hook-injected sessions therefore add nothing to either field.